**The on_click handler for recording demonstrations**

`on_click` is the sample click handler in Anthropic's May 13, 2026 article "Best practices for computer and browser use with Claude". It builds a `WorkflowStep`, the record of one demonstrated action, then attaches a screenshot with a circle drawn at the click position. Anthropic recommends that each click get a human-readable description, generated from aria-labels, text content, or a quick Claude call.

```python
def on_click(event):
    step = WorkflowStep(
        action="click",
        selector=generate_selector(event.target),
        coordinates={"x": event.client_x, "y": event.client_y},
        url=current_url(),
        description=generate_description(event.target),
        timestamp=now(),
        viewport_dimensions=get_viewport_size(),
    )
    # Annotate screenshot with a circle at the click position
    screenshot = capture_screenshot()
    step.screenshot = annotate_with_circle(screenshot, event.client_x, event.client_y)
    workflow_steps.append(step)
```